Lift-pass reservations at a ski resort's booking assistant sometimes take a minute and sometimes a blink. The handler always acknowledges Claude's call with "in progress", and on fast days a second answer is appended before Claude has replied at all.

The Claude Messages API rejects that with `each tool_use must have a single result`, because two results for one async tool call need a response from Claude between them. When the older is the call's first running result (`status: "running"`), look at the newer one.

If it's final, say the confirmed reservation, replace the two results with the newer one alone.

If it's running too, say "payment authorized, seats pending", do the opposite. Remove the newer result, keep the first, and send the removed output after Claude's next response.